**MCP tool calls after compaction in Claude Code**

MCP tool calls made after a conversation was compacted were improved in Claude Code 2.1.337, released December 4, 2026. The improvement applied on third-party providers, and also when telemetry or feature flags were turned off. In those setups, Claude knew after the compaction which tools it had loaded and was able to load them again.